# Code review: the wrong fast mode variable in a Claude Code gateway script

A teammate submitted this shell setup after `/fast` in Claude Code reported "Fast mode has been disabled by your organization", although the organization has fast mode (the faster, more expensive configuration for supported models) enabled:

```bash
export ANTHROPIC_BASE_URL="$GATEWAY_URL"
export ANTHROPIC_AUTH_TOKEN="$GATEWAY_TOKEN"
export CLAUDE_CODE_SKIP_FAST_MODE_NETWORK_ERRORS=1
```

**Comment 1: why the message appears.** These machines authenticate with `ANTHROPIC_AUTH_TOKEN` and nothing else. With no claude.ai login, no API key and no cached successful availability check, Claude Code assumes that the organization has disabled fast mode and never sends the availability request to `api.anthropic.com`.

**Comment 2: the third line doesn't help.** `CLAUDE_CODE_SKIP_FAST_MODE_NETWORK_ERRORS` doesn't apply to token-only authentication. Replace it with the variable that skips the check entirely:

```bash
export ANTHROPIC_BASE_URL="$GATEWAY_URL"
export ANTHROPIC_AUTH_TOKEN="$GATEWAY_TOKEN"
export CLAUDE_CODE_SKIP_FAST_MODE_ORG_CHECK=1
```

**Comment 3: the same line covers an intercepting proxy.** A proxy can catch the check and reply with a page of its own, as a TLS-inspecting proxy does when it returns a block page with HTTP status 200. Claude Code takes that page as an answer that fast mode is disabled and shows the same message. `CLAUDE_CODE_SKIP_FAST_MODE_ORG_CHECK=1` resolves this case too, and the network-errors variable again doesn't apply.

**Comment 4: this is no policy bypass.** Both variables affect the client-side check only. If an admin later disables fast mode and the API rejects a fast request for that reason, Claude Code retries it at standard speed, turns fast mode off, and `/fast` reports that the organization has disabled it.